The Claude API lists token counting as available for the Messages API with all models. Token counting returns an estimate of how many input tokens a message contains before that message is sent. The endpoint, `/v1/messages/count_tokens`, counts under the tokenizer of whichever `model` the request names, so a developer passes the ID that will handle the real request, such as `claude-opus-5-6` or `claude-fable-5-2`.